**Q: For a plain Zoom backend with no AI in it, I assume webhooks are always a required part of the chain?**

They are conditional. The partner-built Zoom plugin for Claude, in Anthropic's `knowledge-work-plugins` repository, describes this setup as Pattern A, the API-only deterministic backend, in its "APIs vs MCP Routing" guide. The pattern chains three of the plugin's skills:

1. `zoom-oauth` covers app auth and the token lifecycle.
2. `zoom-rest-api` covers the create, read, update and reporting endpoints.
3. `zoom-webhooks` covers async event processing, if needed.

Only the third step carries that "if needed" condition, so a backend with no asynchronous events to process can stop after `zoom-oauth` and `zoom-rest-api`.